**Limiting a workspace compared with archiving it**

An admin who wants to rein in a Claude Platform workspace, one of the divisions of an organization's API usage, has two different tools in the Claude Console.

**Limits** constrain a workspace that is still in use. Spend limits and rate limits are separate settings, and the Console places them on different pages, so an admin who wants both sets each on its own page.

**Archiving** ends the workspace's use. It is done from the workspace's **More actions** menu (three dots) by selecting **Archive workspace**, and there is no way to reverse it.

| Item | State after archiving |
| --- | --- |
| The workspace | Deactivated |
| Developer API keys created for it | All archived within seconds |
| Keys scoped to the organization | No longer able to act in that workspace |
| Historical data | Kept for reporting |
| Admin API key listings | Still include the workspace's keys, marked as archived |

Consider a staging workspace that costs more than planned but still serves a test suite. A spend limit addresses the cost. Archiving would archive the test suite's workspace-scoped key almost immediately, and the workspace could not be restored. Archiving suits a workspace that nothing depends on any longer, and past usage stays available for reports. Seeing its keys in an Admin API listing later is expected and does not mean they are active.